**What makes a Claude Enterprise role update come back as 400? I'd like to handle the cases before running a bulk job.**

Plan for three situations with the Admin API's `POST /v1/organizations/users/{user_id}` endpoint:

- **The member already holds an administrative role.** People who are `owner`, `membership_admin` or `primary_owner` can't be changed through this endpoint, so filter them out of your batch.
- **You are assigning an administrative role.** The endpoint sets only `user` or `managed`.
- **Your identity provider manages roles.** With advanced SSO or advanced SCIM provisioning controlling roles, role updates return 400.

For the first two, make the change in claude.ai organization settings, where administrative roles are managed. Check the third before you write the job, since it applies to the organization's role updates in general rather than to particular members.